"My note disappeared," reports a travel planner. Her booking agent was waiting for a hotel confirmation when she typed a change of dates. An error followed, and the agent never reacted to the new dates.

The product is built on Claude Managed Agents (beta) with async tools, in which scripts make the agent's calls. The thread sat at `requires_action`, the idle reason that shows a call waits on the client. As the server started to run the thread again, an `exhausted` error came from outside a model request. That error is a `session.error` event with a `retry_status` of type `exhausted`. Because the hotel call still waited, the thread went idle with `requires_action` again. In this case the message or answer that was sent stays unread until the thread gets its next input. The developer can supply that input by answering the hotel call or sending another message.